For programmatic tool calling (PTC) on the Claude API, token cost scales with the final output of the script Claude writes to call tools. Intermediate tool results do not drive that cost. PTC is therefore a good match for workflows with many sequential tool calls, and for those where intermediate results are large and should be filtered before they hit the context window.